**The same pass rate for about 40% less**

A developer who has tests or a verifier can tell which of Claude's outputs failed, and so does not have to pay for `high` effort on every task. Anthropic measured roughly 40% lower cost, with no change in pass rate, by starting at the `low` effort level and sending just the failures back at `high`, compared with `high` throughout. This pattern of re-running failures depends on having that check, and the figure is directional rather than guaranteed.